**Q: Does business-pulse, in Anthropic's Small Business plugin, gather all its metrics first and then go looking for risks afterward?**

No. The business-pulse skill tells Claude to run its risks scan alongside the metric pulls, without waiting for the metrics to finish. Among the conditions it checks are overdue receivables, meaning unpaid ledger invoices or aged receivables more than 30 days past their due date. In HubSpot it looks for stalled deals, which are open with no activity for 7+ days, and slipped deals, which are open with a closedate in the past. In Gmail or Microsoft 365 it flags mail threads that are `is:important` or contain escalation keywords.